**Scoping memo: who does what in a Rust PDF-report agent**

The planned agent reads PDF reports, looks up figures with tools, and calls `claude-opus-5-6` through Anthropic's Rust SDK (`anthropic`, beta). This memo separates work that the SDK covers from work that the team must estimate.

**Covered by the SDK**

File encoding needs no code from us. `DocumentBlockParam::from_pdf_bytes(bytes)` base64-encodes a report from its raw bytes. Scanned pages stored as PNG go in with `ImageBlockParam::from_bytes(bytes, Base64ImageSourceMediaType::Png).into()`, placed next to a `ContentBlockParam::text("...")` block in the array given to `MessageParam::user`.

**Written by the team**

The tool-use cycle is ours. The Rust SDK ships without a tool runner, the helper that would execute requested tools and return their results, so we write a manual loop.

One data source is exposed as an MCP (Model Context Protocol) server, and the SDK has no MCP helpers. We can rely on the MCP connector, or we can declare that server's tools as our own. The second option puts those tools into the manual loop that we are already writing.

**Configuration to settle**

Our API key isn't limited to one workspace, so requests must name theirs. The per-request form is `.workspace_id("wrkspc_...")` on the params. The client-wide form is:

```rust
anthropic::ClientBuilder::from_env()
    .default_header("anthropic-workspace-id", id)
    .build()?
```

The Admin API refuses that header. If the agent later gains administrative calls, they can't go through a client built this way.